How does the outcome of a job that finished minutes later get matched to the call that started it? With async tools on the Messages API, available on Claude Opus 4.8 and newer models, the application sends another `tool_result` block labeled with the ID of the original `tool_use` block. If Claude's `run_tests` call had the ID `toolu_01` and was first answered with `status: "running"`, the outcome is:

```json
{ "type": "tool_result", "tool_use_id": "toolu_01", "content": "227 passed, 1 failed: test_login" }
```

The reused value is the `tool_use_id`, and it is present in both the running result and the final result.